# Briefing: evidence in Anthropic Terraform provider reviews

**Context.** The review instructions for `anthropics/terraform-provider-anthropic`, kept in REVIEW.md, put breaking changes first because people apply configurations and state they wrote months ago, unattended. Several of its rules concern proof: who supplies it, and what form it takes.

**From the reviewer.** When a break is not obvious, the finding carries a reproduction. This is the smallest configuration that shows the break, and it is written against the base branch, which REVIEW.md treats as released.

**From the pull request.** Two kinds of change can avoid blocking: an error moved from apply to plan, and a break that comes with a state migration. Each has conditions that the pull request must demonstrate. A condition that is unmet, or merely not shown, draws the usual blocking finding, and the reviewer names that condition. One example is a new plan-time error submitted without the base's failing configuration and API error, or a test that pins the failure.

**From the test suite.** CI's `breaking-changes` job runs `tools/tfcompat` to compare the base and head providers, and it never applies. Some classes of break occur while the provider is talking to the API, where the job cannot see them at all. For those, reviewers ask for a provider test instead of a `tools/tfcompat` check.

**Stated rationale.** REVIEW.md wants breaks that CI missed turned into a `tools/tfcompat` check or a provider test, and gives this reason: "A break that review finds and the tooling never learns is one a user finds next time."